**For an internal catalog page I want a friendly title, a version label and a last-changed date per plugin. Which fields?**

Use `display_name`, `manifest_version` and `updated_at`. When you call `GET /v1/organizations/plugins` in the Claude Enterprise Plugins API, plugin objects arrive in the `data` array, with a `next_page` token beside it. A trimmed example:

```json
{
  "data": [
    {
      "type": "plugin",
      "id": "plugin_01Hq3vX8kZcN2mB7pR4tY9wL",
      "name": "sales-toolkit",
      "display_name": "Sales Toolkit",
      "description": "Account research and call prep for the sales team.",
      "manifest_version": "1.4.0",
      "created_at": "2026-09-01T17:04:11Z",
      "updated_at": "2026-09-15T14:12:30Z"
    }
  ],
  "next_page": "page_xK9f2LqT7vNw3pRzBd8sHy"
}
```

The `plugin_`-prefixed `id` identifies the plugin, whereas `name` is unique only within its marketplace. `description` gives you a subtitle, and `created_at` is the other timestamp.